A developer at a veterinary clinic chain plans to type a credential into a YAML manifest so the cluster can link Claude to the appointment tools. For an MCP tunnel in Claude Enterprise on Kubernetes, that credential is the connect token, which an Owner creates on the tunnel's page in claude.ai. It goes into a Secret named `tunnel-connect` in a dedicated namespace, pasted at a prompt:

```bash
kubectl create namespace mcp-tunnel
(
  printf 'Connect token: '; read -rs TOKEN; echo
  [ -n "$TOKEN" ] && printf %s "$TOKEN" |
    kubectl -n mcp-tunnel create secret generic tunnel-connect \
      --from-file=connect-token=/dev/stdin
)
```

Run this in bash or zsh. Success looks like `secret/tunnel-connect created`. If the install uses a name other than `mcp-tunnel`, put that name in both commands. The token deserves care: any tunnel client that connects with it can receive any request for the tunnel.